**From Figma mockups to prototypes, and requirements grounded in the code**

A designer who wants a Figma mockup turned into a functional prototype and a product manager who wants requirements that reflect the actual constraints of the codebase are both non-technical contributors. Anthropic's guide to scaling agentic coding across an organization says that each of them can do this work with agentic coding tools, its term for AI systems that understand context, plan approaches, and execute entire coding tasks with minimal human oversight.